**Does it matter for `permission_denied` events whether I handle approvals with a callback or with an MCP tool?**

Yes, the TypeScript Agent SDK treats them differently. Suppose you supply a `canUseTool` callback and keep the default `permissionPrompts: 'host'`. Permission prompts then go to your callback, and `SDKPermissionDeniedMessage` (`subtype: "permission_denied"`) reports the denials Claude Code makes by itself without calling that callback.

If you name an MCP prompt tool in `permissionPromptToolName` instead, the event by default doesn't report denied tool calls. Under either setup, denials decided on the `PreToolUse` hook path are skipped and the event is best-effort, so use `permission_denials` on the result message as the authoritative list.